A newspaper's archive-indexing agent must start running its commands on a server that can reach an internal photo database. The developer opens a blank file to copy out the agent's model, prompt, and tools for a second version.

No copy is needed. In Claude Managed Agents (beta), those three settings belong to the agent, and the environment sets where tools and code run. Moving from a cloud environment to a self-hosted sandbox goes like this:

1. Keep the existing agent.
2. Create a `self_hosted` environment.
3. Reference that environment's ID in new sessions and deployments.

The newspaper also runs a worker, the program that executes the agent's bash and file tool calls on its server. The worker authenticates with an environment key generated in the Claude Console, except on Claude Platform on AWS and Claude Models on Google Cloud (Anthropic managed), where it uses the platform's credentials.